A product manager at a furniture maker sees several requests waiting in the team's shared workspace. One of them, a colleague's tag asking for a page to be brought up to date, is ready to hand off. He wants that single item done and returned for a check, with the others untouched.

In the ActVox plugin for Claude, `actvox-worker` handles this. It works one ActVox assignment or @mention that the user has named. It takes the item, does the work in the workspace, reads the result back and submits it for review. There is a condition on its use: it is meant to run only after the user has picked a specific item. The manager therefore names his colleague's @mention first. To see what is waiting before choosing, he can run `/actvox-inbox`, which lists tasks and @mentions without changing them.